**Briefing: what students see and what teachers see in a k12-lesson-plan-creation ELA lesson**

The ELA reference for the `k12-lesson-plan-creation` skill, in the anthropics/k12-teacher-skills repository, splits lesson content between a student page and teacher-facing material. Both draw on entries registered under `shared` in `lesson.json` and pulled in with `from_shared`.

The student page, when one is emitted, begins from a layout that Claude is told to adapt. "Before you read" shows `from_shared:anchor_task`, followed by an `answer_box` if students write a prediction. "Text" shows `from_shared:passage` and is dropped whenever the text isn't reproduced. "Read and respond" groups each numbered question with an `answer_box`. After a `page_break`, a heading written for kids introduces the exit ticket:

```
"<exit heading, kid-facing>"     group[ from_shared:exit_ticket, answer_box ]
```

That exit ticket entry, `shared.exit_ticket`, has a prompt in its `student` field and may have a collection note in its `teacher` field. Criteria for judging responses belong in the lesson plan, where a `cards` block is placed once the ticket has been pulled in; `example_lesson.json` demonstrates the placement. Teachers sort each response into one of three buckets:

- Got it
- Almost there
- Needs re-teaching

Other entries take their shape from files elsewhere in the skill. The schema in `references/lesson-json.md` governs `shared.vocabulary`, `shared.misconceptions` and `shared.look_fors`, the last of which lists the student behaviors a teacher watches for during work phases. The observation template for an ELA lesson is laid out the same way as the math version described in `references/math.md`.